After prototyping with raw JSON, the developer of a wine-pairing kiosk moved the code to the Claude Python SDK and kept a line like `caps["structured_outputs"]["supported"]`. The kiosk now stops at launch.

Objects that the Python SDK returns from the Models API aren't dictionaries. Every field is a typed attribute, and that includes `capabilities`, so square-bracket access on the model object or on its capabilities raises `TypeError`. Dot notation is the form that works, with the same names as the JSON keys:

```python
m = client.models.retrieve("claude-opus-4-8")
print(m.display_name)
if caps := m.capabilities:
    print(caps.structured_outputs.supported)
```

The `if` line stays in place because `capabilities` can be `None`. Any leftover `m["display_name"]` needs the same rewrite to `m.display_name`.